Fifteen minutes and one use is all the time and attempts that a Slack admin and a Claude organization Owner get from a code when setting up Claude Tag, so they should coordinate to be online together. The Slack side needs a workspace admin, or a Grid org admin on Enterprise Grid, to install the app and generate it. One person may fill both roles. This short-lived credential is the pairing code.